**How to connect an OIDC identity provider to self-hosted Claude Managed Agents**

These steps enable single sign-on, so that callers can use tokens from your OpenID Connect (OIDC) identity provider. You need access to self-hosted Claude Managed Agents first, which you request from your Anthropic account team.

**1. Register the server.** In the identity provider, register the server as an API and give it an identifier such as `api://cma-server`. Have your clients request tokens for that identifier.

**2. Describe the provider in the settings file.** Add an entry under `auth.issuers`:

```yaml
auth:
  issuers:
    - name: okta
      issuer_url: https://login.example.com/oauth2/default
      audiences: [api://cma-server]
      roles:
        - group: cma-admins
          role: admin
        - group: "eng-*"
          role: developer
```

Fill in each field as follows:

* Choose `name` with care. It labels the issuer in log lines, and the server stores it as part of the creator of every resource. Once people have created resources, leave it unchanged.
* Set `issuer_url` to exactly the value in your tokens' `iss` claim.
* List in `audiences` the values that a token's `aud` claim can carry, such as the identifier from step 1.
* Use `roles` to map groups to `admin`, `developer`, or `user`. When several entries match, the highest role wins, so someone in both `cma-admins` and `eng-platform` becomes `admin`.

The `roles` entries above are unsafe for a provider that signs all its customers' tokens under one issuer URL, such as Google or GitHub Actions. Those providers need exact, quoted values from a claim whose values only your own callers hold.

**3. Restart your servers.** After the restart, send a request with a token to check that sign-in works.